**Controlling the summarization prompt for compaction in the Claude beta Messages API**

By default, the server supplies its own prompt when the Claude beta Messages API summarizes a conversation into a `compaction` block. A request can substitute a different prompt, and the replacement applies to that request. Passing an empty or whitespace-only value is treated as passing none, which leaves the server's prompt in use. The substitute prompt is given as `instructions` in `BetaCompactionConfig`.